**The `auth` attribute of `anthropic_beta_vault_credential`**

`auth` is a read-only attribute of the `anthropic_beta_vault_credential` data source, which reads a credential stored in a vault through the Anthropic Terraform provider (public beta). It holds the authentication configuration for the credential. Its nested schema has three attributes, all read-only: `environment_variable`, `mcp_oauth` and `static_bearer`.

```
auth
  environment_variable (Attributes)
  mcp_oauth            (Attributes)
  static_bearer        (Attributes)
```